**How should I handle files that my Claude browser agent downloads?**

*I was going to let them land in a shared work folder so Claude's shell tool can open them right away.*

Avoid that design. For the browser toolset in the Anthropic Python and TypeScript SDKs (beta), set up downloads like this:

- Make the download directory yourself, and give it mode `0700`.
- Mount it with the options `noexec,nosuid,nodev`.
- Place it where Claude's other tools, such as a shell or a file tool, can't get to it.
- Wait for a person's decision before running a downloaded file or bringing its contents into the conversation.

Your shared folder breaks the third rule, and opening files immediately breaks the fourth.